A procurement lead at a logistics company is asked to confirm that the engineering group can buy automated pull request handling from Anthropic. He needs a short eligibility checklist before he books a meeting.

The product is Claude Ship, and it is in beta. Two things must be true: the company is a Claude Team or Enterprise customer, and it uses GitHub.

Three configurations rule an organization out. Claude Ship is not available to organizations with Zero Data Retention, with the HIPAA configuration, or with customer-managed encryption keys.

His check therefore has three steps. He confirms that the plan is Team or Enterprise, confirms that the repositories are on GitHub, and asks the Claude admin whether any of those three settings applies to the organization.